Why does a Skill ID that was valid under the Claude API's `skills-2025-10-02` beta seem to vanish after the header is removed? One possible cause is that every version of that Agent Skill was deleted while the beta was in use. The Skill still exists and can still be deleted, but there is no current version to show for it. Until someone uploads a version, the Skills API leaves it out of list responses, and fetching it directly with `GET /v1/skills/{skill_id}` produces a 400 error.